Dmitri manages e-commerce for a small bicycle-parts retailer, and he reads any advice with one question in mind: could it steer him toward somebody's product? He is about to try a Claude plugin on the company's Wix shop and wants that answered first.

The marketplace listing for WiX Stores Sales & CRO - Automations.app addresses it with a disclosure: "Results may recommend a free signup for Poptin's own service or mention its paid plans." The plugin audits a Wix Stores URL to find what is costing the store sales, and the results of that work can take either of two promotional forms, a suggested free Poptin signup or a mention of Poptin's paid plans. The wording is "may", so the listing does not say this happens every time. Dmitri can read any Poptin recommendation with that disclosure in view.